Two checks apply when reviewing a Java build file that pulls in extra Claude functionality, whether a cloud platform integration or the client-side MCP helpers. First, `anthropic-java` should still be listed, as `AnthropicOkHttpClient` comes from it. Second, the version on the extra dependency should equal the version on `anthropic-java`. These are the installation rules for what the Anthropic Java SDK calls add-on artifacts.

```kotlin
// Both entries present, versions identical
implementation("com.anthropic:anthropic-java:3.27.0")
implementation("com.anthropic:anthropic-java-mcp:3.27.0")
```